web-artifacts-builder is a skill in Anthropic's anthropics/skills GitHub repository. A skill is a folder of instructions, scripts and resources that Claude loads dynamically for a specialized task. This one is a suite of tools for creating elaborate, multi-component claude.ai HTML artifacts with modern frontend web technologies, namely React, Tailwind CSS and shadcn/ui. Its description limits it to complex artifacts that require state management, routing or shadcn/ui components, and says it is "not for simple single-file HTML/JSX artifacts."